`replayed thinking blocks in the later request: N` is a line printed by `prefix_diff.py`, the script that compares consecutive captured Claude API requests for preserved-thinking breaks. It matters as much as the `MATCH` or `MISMATCH` verdict. Preserved thinking, on models such as Claude Fable 5.1 and Opus 5.5+, checks replayed `thinking` blocks against the conversation that produced them. When N is 0, no block existed to check, so the pair proves nothing about preserved thinking. Expect this on the first pair of a conversation and with harnesses that strip thinking.